**Token counting method names for advisor estimates, by SDK**

The token counting call on the Claude API gives a rough input estimate for the beta advisor tool (`advisor_20260301`) when `model` is the advisor model and the messages are the same.

| Interface | Call |
| --- | --- |
| Python | `client.beta.messages.count_tokens()` |
| TypeScript | `client.beta.messages.countTokens()` |
| Go, C# | `client.Beta.Messages.CountTokens()` |
| Java | `client.beta().messages().countTokens()` |
| PHP | `$client->beta->messages->countTokens()` |
| Rust | `client.beta().messages().count_tokens()` |
| CLI | `ant beta:messages count-tokens` |
| HTTP | `POST /v1/messages/count_tokens` |